**Finding the `slch_` or `slws_` ID that a Get request needs**

Retrieving a channel or workspace from the Claude Tag API takes the API's own ID, and a filtered list supplies it. For a workspace, pass Slack's ID as `slack_workspace_id` to List Slack Workspaces. For a channel, call List Slack Channels with the mandatory `slack_workspace_id` plus `slack_channel_id`. Go and C# write these as `SlackWorkspaceID` and `SlackChannelID`, PHP as `slackWorkspaceID` and `slackChannelID`, and Java as `slackWorkspaceId` and `slackChannelId`. This beta API is for Claude Enterprise organizations only.